**Q: Do pre-stable MCP extensions use a special ID such as `io.modelcontextprotocol.experimental/<name>`? I also remember that breaking changes always need a new identifier.**

Neither holds under SEP-3392 (Extension Lifecycle, created 2026-09-25). It rejected separate identifiers for Experimental and Beta extensions, since implementers would have to change code and identifiers at every stage change. An extension at those stages keeps its identifier and SHOULD add or increment a `revision` string in its settings object when it makes a breaking change.

The rule you remember is from SEP-2133, which SEP-3392 replaced because it leaves old and new behavior coexisting indefinitely. A Stable extension's behavior now follows the Model Context Protocol revision that the peers negotiate. A new identifier is used only when both behaviors must coexist under one protocol revision.